**Timeline: one matter from opening to archive in the ip-legal plugin**

This sequence follows a matter named `acme-trademark-2026` through `/ip-legal:matter-workspace`, a command in the ip-legal plugin of Anthropic's claude-for-legal repository. The command accepts `<new | list | switch | close | none> [slug]`, and the slug is the matter's short name.

**Opening.** `new acme-trademark-2026` creates the workspace after a short intake. One intake item is the matter type, chosen from trademark clearance, trademark enforcement, DMCA, patent FTO (freedom to operate), patent infringement, IP clause review, OSS compliance, portfolio maintenance, or other. The folder is `matters/acme-trademark-2026/`, inside `~/.claude/plugins/config/claude-for-legal/ip-legal/`, the directory that also holds the practice profile in `CLAUDE.md`.

**Activation.** `switch acme-trademark-2026` makes it the active matter.

**Working period.** The folder's files have separate jobs. Client, counterparty, matter type, key facts and overrides go in `matter.md`. Events, decisions, drafts and reviews are logged by date in `history.md`. Free-form working notes belong in `notes.md`, and skill outputs for the matter can go in an optional `outputs/` subfolder.

**Checking status.** `list` shows the matters with their status and an active flag.

**Stepping away.** `none` detaches from any active matter, and work proceeds at practice level only.

**Closing.** `close acme-trademark-2026` archives the matter. The folder moves to `matters/_archived/acme-trademark-2026/`, and the close date is logged in `history.md`.

**Afterward.** Nothing has been deleted, because archiving is not deletion under this skill. The closed matter is no longer active, and it remains readable for retention and conflicts purposes.